**Q: We run an internal plugin marketplace for our Claude organization and have a few admins touching it. Somebody removed its GitHub webhook last week. Is there a trail for that sort of thing?**

Yes. Look for `marketplace_webhook_deleted` in the Claude Compliance API's activity feed, `GET /v1/compliance/activities`. It is recorded when an admin removes a marketplace's GitHub push webhook, and `marketplace_webhook_provisioned` is recorded when an admin provisions one.

Other admin actions on organization marketplaces have their own types. `marketplace_created`, `marketplace_updated` and `marketplace_deleted` cover the marketplace itself. `marketplace_manager_role_assigned` means an admin allowed an RBAC (role-based access control) custom role to manage an organization plugin marketplace, and `marketplace_manager_role_unassigned` means an admin stopped a custom role from managing it.